**Where do the numbers come from?**

A data analyst at a logistics firm is asked to vet a new way of producing the weekly fleet summary. Before trusting it, she wants to understand how Claude gets from a request to a figure.

The listing for the Samsara MCP plugin in the Claude marketplace describes the process in three parts. Claude uses Samsara's tools to find the queries available for the user's account. It runs those queries against the account's live data. It also works through multi-step tasks, with building a weekly report given as the example.

For the analyst, this means figures come from queries run on live Samsara data and not from an exported spreadsheet. The plugin's listed tools include `describe_query` and `run_query`. Once a weekly report is built, she can ask follow-up questions on any number in it.